**Who handles the case? A guide to Lyft's split between Claude and human agents**

Lyft, a North America-based mobility platform reaching thousands of cities on six continents, runs its AI support assistant on the Claude Platform. The assistant serves riders and drivers alike, and it works alongside human agents. Anthropic's case study of Lyft describes the division of work as follows.

**Is it a driver onboarding question?** This is part of driver support, where Lyft first deployed Claude. Onboarding combines platform-wide policies with requirements specific to each region, and the case study calls it the kind of nuanced, educational task at which Claude excelled.

**Is it a rider's charge dispute or a problem with a ride experience?** Lyft added these when it expanded Claude from drivers to riders. Issues of this kind previously required human investigation.

**Does it involve a safety concern, a complex dispute, or a need for empathy?** These cases require human judgment, so the system routes the customer to a human agent. The agent receives an AI-generated summary of the conversation so far and can grasp the issue faster.

**Will the split stay where it is?** Lyft expects Claude to take on increasingly complex issues to give customers time back, while human agents stay focused on matters that need human empathy and understanding. Its goal is support that feels personal whether the customer is dealing with AI or a person: fast when speed matters, and deeply attentive when connection matters.